An administrator who needs to look up every managed setting available in Claude Code has a reference beyond the sample files in the anthropics/claude-code GitHub repository, which are community-maintained starting points that may be unsupported or incorrect. The README for those samples directs readers to complete documentation on all available managed settings at https://code.claude.com/docs/en/settings.